**An image removed to stay under a size limit**

A client enforces a size cap and drops an image from an early message before its next request to Opus 5.5. The history no longer equals what was sent before, so reasoning produced after that message is invalidated. Cutting off old turns, condensing history in the app, or paring down earlier tool results has the same effect. The mechanism responsible is preserved thinking, which compares the conversation as the client submitted it. For that reason, threshold compaction and context editing performed by the Claude API itself are never treated as changes.